**From habit I was about to use a CPU limit and a memory request to size our Claude Managed Agents server on Kubernetes for dynamic workflows. Is that the right pairing?**

It's the reverse. For self-hosted Claude Managed Agents, set CPU as a request and memory as a limit. Both keys sit under `server.resources` in the server values file:

- `requests.cpu` holds the CPU amount, and the recommendation is 4 vCPUs.
- `limits.memory` holds the memory amount, and the recommendation is 8 GiB, plus 1 GiB with the Files API.

Those amounts are per server. They apply when runs of dynamic workflows (a beta feature in which an agent-written script starts many agents) often approach 128 workflow agents at once, the maximum under the default `scheduler.max_concurrent_turns`.